Claude Opus 5.6 and Claude Sonnet 5.6 need the computer toolset for computer use, the tool that lets Claude operate a desktop your application provides. The `tools` entry is:

```json
{"type": "computer_toolset_20260801"}
```

The earlier computer use tools, such as `computer_20251124`, return a 400 with these two models. Amazon Bedrock is no exception here: the 400 occurs there as well.